**Once I've authorized my Zoom app for the MCP connector, the access token lasts until I revoke it, doesn't it?**

It does not. According to the MCP OAuth setup guide in the partner-built Zoom plugin for Claude, a Zoom OAuth access token expires after about 1 hour. To keep going, you use the refresh flow with the `refresh_token` that came back from the original token exchange. That flow exchanges the `refresh_token` for two values: a new `access_token` and a replacement `refresh_token`. The guide says to treat refresh tokens as single-use, so the replacement is the one to store for the next refresh.